**Q: My TypeScript code expects a `BetaExternalKey` back when I validate or delete an organization external key with the Anthropic SDK. Is that the correct type?**

It isn't. In the Anthropic TypeScript SDK, these two beta methods have their own response types, and neither type name carries the `Beta` prefix.

```ts
const result = await client.beta.organization.externalKeys.validate(externalKeyID);
const deleted = await client.beta.organization.externalKeys.delete(externalKeyID);
```

`validate` sends POST /v1/organizations/external_keys/{external_key_id}/validate and returns an `ExternalKeyValidateResponse`. `delete` sends DELETE /v1/organizations/external_keys/{external_key_id} and returns an `ExternalKeyDeleteResponse`. The external key's ID is the single argument to each. `BetaExternalKey` is the return type of `create`, `retrieve` and `update` on the same resource.